The alert-watch routine in Anthropic's oncall-kit has Claude watch a team's alert channels and triage what fires. According to the kit's `routines.md` template, the choice of channels this routine covers is the one thing the user controls that dominates cost. The template advises against watching high-volume channels whose alerts are rarely actionable, and says to fix those alerts first.